**I left my old job, the mailbox is closed to me, and now I can't log in to Claude. My subscription is still tied to that address. Am I stuck paying?**

You can still get it cancelled through the Support team. If you've lost access to the email address of your Claude account and can't log in, contact Support from an email address you can access and cc the old address on your message. In the message, confirm that you want to cancel the subscription associated with the copied email address, so the team can assist.

If you plan to open a new Claude account and verify it with the same phone number, use that same message to ask Support to unlink the number from the old account.